**`iat` and `exp` in the Zoom plugin's Cobrowse examples**

`iat` (the issued-at timestamp) and `exp` (the expiration timestamp) are numeric claims in a Zoom Cobrowse SDK JWT. In the customer and agent token examples of the partner-built Zoom plugin, `iat` is the current time in seconds, and `exp` is that same expression plus 3600. The example tokens therefore last one hour.

```javascript
iat: Math.floor(Date.now() / 1000),
exp: Math.floor(Date.now() / 1000) + 3600
```